A workspace-scoped personal key, a Claude Developer API key that acts as you and works in one workspace, can be created by anyone who is a Workspace Developer, Workspace Limited Developer, or Workspace Admin in that workspace. Organization developers who are members of the workspace can create one too. Organization admins qualify in any workspace, since they have the Workspace Admin role in every workspace.